The `x-api-key` header carries your Compliance Access Key on requests to the Access Transparency transparency log (beta), and the `anthropic-version` header accompanies it. Every Compliance API request uses this pair. Your organization must also have the Compliance API enabled. This curl command reads the latest signed checkpoint:

```bash
curl --fail-with-body -sS \
  "https://api.anthropic.com/v1/compliance/transparency_log/checkpoint" \
  -H "x-api-key: $ANTHROPIC_COMPLIANCE_ACCESS_KEY" \
  -H "anthropic-version: 2026-10-21"
```